**Cleaning up a test workspace's agent resources with Terraform**

After an experiment with Claude Managed Agents, destroying the configuration through the Anthropic Terraform provider removes environments, vaults, vault credentials and memory documents by deleting them. Two types carry a detail to remember. A skill goes together with its entire version history, which is how `anthropic_skill` behaves. A memory store is deleted only if it isn't archived, which is the exception on the beta type `anthropic_beta_memory_store`. Resources with deletion protection still enabled make `terraform destroy` stop with an error.